**Q: I'm new to all this, and I keep seeing "Claude on Amazon Bedrock." Is Bedrock another AI model that competes with Claude?**

No, Amazon Bedrock is a service rather than a model. It is a fully managed service that provides Amazon Web Services (AWS) customers with secure cloud access to foundation models, along with tools for building generative AI applications. Claude, Anthropic's model, is something that customers reach through that service. Anthropic announced on September 28, 2023 that Claude was generally available on Amazon Bedrock, so every AWS customer could build with it. "Claude on Amazon Bedrock" therefore means Claude accessed through this AWS service.